Sofia inherited a Windows call-center tool that signs in to Zoom, and the sign-in hangs. She cannot tell whether Zoom's reply is reaching her code at all or is being mishandled after it arrives.

One printed line separates the two cases. The authentication guide in the Zoom plugin, in Anthropic's knowledge-work-plugins repository, suggests adding output inside `onAuthenticationReturn(AuthResult ret)`, the callback through which the Zoom Windows SDK reports the authentication result:

```cpp
void onAuthenticationReturn(AuthResult ret) override {
    std::cout << "CALLBACK FIRED! Result: " << ret << std::endl;  // Does this print?
}
```

Sofia runs the tool and watches the console. If "CALLBACK FIRED!" never prints, the guide's diagnosis is that the app is not processing Windows messages, and its waiting code needs a loop that calls `PeekMessage`, `TranslateMessage` and `DispatchMessage`. If the line does print, the result code beside it shows what the SDK returned.